**What's the layout of the memo that `/legal-clinic:memo` produces?**

The Case Analysis Memo template in the legal-clinic plugin of Anthropic's claude-for-legal repository follows a fixed order. It starts with a Bottom line, which says to take the case, decline because of X, or get more information on Y with a stated next step. Issues Presented follows, with each issue written as a question. Each issue then gets its own block with Rule, Application and Conclusion headings. After the last issue come Strengths, Weaknesses and Open Questions, and then a Research gaps summary.